# Questions and answers: checking and removing Claude's Slack connections

**How many connections are there?**
Two. The Claude app in Slack lives in the workspace after a Slack admin installs it. The Slack connector, available on Team and Enterprise plans, lives in claude.ai and lets Claude search the workspace's channels, direct messages, and files. Each one is disconnected separately.

**Where do I see the Claude app's connection status?**
Inside Slack. Select **Claude** in the sidebar, then open the **Home** tab to view your connection details.

**How can I tell that the Slack connector connected successfully?**
Look at **Slack** under **Customize > Connectors** in claude.ai (claude.ai/customize/connectors). A member connects there by selecting **Connect**, and after a successful connection the same button reads **Disconnect**. **Customize** is the claude.ai page for connectors, skills, and plugins.

**I want to remove my Claude account from the app in Slack. What do I select?**
Open the app's **Home** tab in Slack and select **Disconnect**.

**And to remove the Slack connector?**
Work in claude.ai for that one. Go to **Customize > Connectors**, find **Slack**, and select **Disconnect**.

**What does disconnecting do to my past conversations?**
It removes your account connection and deletes past conversations within 30 days, so consider this before selecting **Disconnect**.

**Which retention rules cover the messages in Slack?**
Your workspace's Slack retention policies apply to the messages in Slack when you converse with Claude there.